Learners in a language app photograph street signs abroad, and the Python developer is hunting for a special picture endpoint to call. None is needed: a Claude vision request is a normal `client.messages.create` call. What makes it visual is the user message's `content`, which is a list of blocks holding an `image` block followed by a `text` block.

```python
import anthropic

source = {
    "type": "url",
    "url": "https://platform.claude.com/docs/images/vision-example.jpg",
}

client = anthropic.Anthropic()
message = client.messages.create(
    model="claude-opus-5-6",
    max_tokens=1024,
    messages=[{
        "role": "user",
        "content": [
            {"type": "image", "source": source},
            {"type": "text", "text": "Describe this image."},
        ],
    }],
)
print(message)
```

To embed base64 data or reference a Files API `file_id`, the developer replaces `source` and leaves the rest alone. On Amazon Bedrock and Claude Models on Google Cloud (Google managed), that source must be base64.